An existing Free, Pro, or Team Claude account on a university email can become unreachable without being deleted. This happens when its user has not been added to the university's single sign-on (SSO) application and therefore cannot log in through SSO. The account remains in existence, but the user is locked out of it when the university's Claude for Education account has "Enforce SSO for Claude.ai" enabled.